**Seeing which commits a force push would drop**

Knowing what a force push would discard depends on having a local copy of the remote branch from an earlier fetch. The Blast Radius mod for Claude Code relies on that most recent fetch when it holds `git push --force` and builds its list of commits. If the branch has never been fetched, the mod tells the user it is unable to list them. A push command that leaves out the remote is treated as targeting `origin`.